**Authenticating CI to the Claude API without a stored secret**

*Our pipeline runs as a service account in our Claude Console organization. I figured we have to paste a secret into the CI settings for that. Any way around it?*

Yes, with workload identity federation, which lets a pipeline authenticate as the service account with no stored secret. The setup has two parts. First, register your CI provider as a federation issuer. Second, add a rule that maps the provider's OIDC (OpenID Connect) tokens to the service account, the non-human organization member that holds the roles your pipeline needs.

To configure this through the Claude Admin API, don't reach for an Admin API key (`sk-ant-admin01-...`), since it covers everything except service accounts and workload identity federation.